# Runbook: Four Surprises in Web Fetch Logs and How to Respond

This runbook is for on-call engineers of an agent built on Claude Platform that uses web fetch, a server tool that the API executes during a request to read webpages and PDFs.

### A response ended with `stop_reason: "tool_use"` and the fetch has no result
Check whether web fetch was called in the same group of parallel tool calls as a client tool, meaning a tool that your application executes. In that case the fetch is pending, not lost. Run the client tools and send their `tool_result` blocks; the API then performs the fetch. Do not fetch the page yourself, and do not write a `tool_result` for the web fetch call.

### One turn made more fetches than expected
`max_uses` caps fetches per turn, with two exceptions to look for. A turn resumed with a resumption token under Resumable Messages (beta) can exceed it. Managed Agents do not offer `max_uses` on web fetch at all.

### A URL with a password or API key in it was not fetched
This is a safeguard. Web fetch will not open a URL that appears to contain a credential unless the system prompt or the text of a user message contains that credential. The rule narrows data exfiltration risk and does not remove it.

### A JavaScript-rendered dashboard could not be read
Such sites are currently unsupported by web fetch. For pages that need a real browser, whether for rendering, clicking or filling forms, consider the browser use tool, in which your application drives the browser and returns page text or screenshots. Since browser use is a client tool, pairing it with web fetch in one parallel group produces the pending fetch described in the first entry.